Sixteen Agent Skills for AEO and Google AI Overview work come packaged together in one entry of the Claude plugin marketplace. Their publisher's listing calls them evidence-based, and the individual skills carry names such as `aio-aggregation-reconciliation` and `aio-inclusion-control-review`. The package that holds all 16 is the AEO & AI Overview Optimizer plugin, which comes from Automations.app.